**Body parameters of `POST /v1/messages/count_tokens`**

The request body of the Claude API's token-counting endpoint, `POST /v1/messages/count_tokens`, takes `messages`, an array of MessageParam objects holding the input messages, and `model`, which names the model. Seven further parameters are optional: `cache_control`, `output_config`, `speed`, `system`, `thinking`, `tool_choice`, and `tools`. Of these, `output_config` holds configuration options for the model's output, such as the output format. A body with no optional parameters looks like this:

```json
{
  "messages": [{"role": "user", "content": "Hello, world"}],
  "model": "claude-opus-5-5"
}
```